Unsaved edits on any tab block a Sign in with Claude app (beta) from being published, so saving them comes first. Next, start the submission from the OAuth app's page in the Claude Console. Up to three prompts can follow. For domain proof, create the TXT record at your DNS provider, click **Check**, wait for **Proven**, and click **Continue**. For **Include your connectors**, decide whether to select any. For terms, select the checkbox. The button that both starts and finishes this flow is **Submit for review**.